A new hire inherited a meal-planning app and found a number in its Claude request that nobody could explain. It seemed to set how much the model reasons before answering. The Anthropic Python SDK call targeted `claude-sonnet-4-6` and contained this argument:

```python
thinking={"type": "enabled", "budget_tokens": 10000},
```

This is extended thinking, a deprecated setting for earlier Claude models. It gives Claude a fixed thinking budget through `budget_tokens`. On Claude Sonnet 4.6 and Claude Opus 4.6 such requests still work despite the deprecation, while Claude 4.7 and later models answer them with a 400 error. Because the app uses Claude Sonnet 4.6, it should migrate to adaptive thinking, where Claude thinks when the request calls for it and effort sets the depth:

```python
thinking={"type": "adaptive"},
output_config={"effort": "high"},
```

The effort level should be chosen by evaluation. Converting the old budget into a level is discouraged.